**Confirming that a downloaded Claude Skills file looks like a PDF**

A quick way to spot a bad download from Claude's `pdf` skill is to inspect how the file begins. In the Claude Cookbook's Skills introduction (October 2025, Python, Skills beta), the file is opened with mode `"rb"` and five bytes are read. A mismatch triggers a warning that the file may not be a valid PDF. This is only basic validation, and the expected value is `b"%PDF-"`. In the snippet, `file_path` points to the saved file.

```python
with open(file_path, "rb") as f:
    looks_valid = f.read(5) == b"%PDF-"

if not looks_valid:
    print(f"File may not be a valid PDF: {file_path}")
```